Adspirer Marketing Analytics & Attribution is a plugin in the Claude marketplace. Its listing describes it as a read-only marketing analytics agent that brings reporting and attribution together across every channel a user advertises on. The user asks what happened and why, and the answer comes back in conversation rather than being pieced together from dashboards.